A community radio station used to check each listener's song dedication individually. After a volunteer switched the Python script to send a whole afternoon's dedications in one Claude API call, the old line `assessment["violation"]` no longer finds its key.

The two prompt formats that Anthropic shows for content moderation with `claude-haiku-4-5-20251001` ask for different JSON. The single-message function `moderate_message_with_definitions` requests a Boolean `"violation"` field saying whether that one message should be moderated. The batch function `batch_moderate_messages` requests a plural `"violations"` key, holding a list of the messages that contain violations, each identified by its `id`.

The yes-or-no check therefore becomes a loop over the parsed reply:

```python
for violation in assessment["violations"]:
    print(violation["id"], violation["categories"])
```

Each `id` is the dedication's position in the submitted batch.